The developer of a smart-home voice assistant sees that much of Claude's output is device commands rather than sentences. She assumes that a setting for how hard Claude works only matters for reasoning, and so wouldn't touch those commands.

The effort parameter on Claude Platform reaches further than reasoning. It affects all tokens in the response: text and explanations, tool calls with their function arguments, and thinking when thinking is active. Since it applies to every output token, it works whether or not the model is thinking.

For the assistant, a lower level means fewer tool calls and terser ones, along with faster and cheaper responses. In the Messages API she sets `output_config.effort`, written in Python as `output_config={"effort": "low"}`. Lower levels give up some capability, so she should confirm that multi-device requests still complete correctly.